**Executive bios in the initiating-coverage template: what goes in them?**

Each key executive gets a name-and-title line followed by a bio paragraph. The report template of the initiating-coverage skill, in the equity-research plugin of Anthropic's anthropics/financial-services repository, lays it out in its Management & Ownership section like this:

```
[Name] - [Title]
[Bio paragraph including:
- Current role and responsibilities
- Prior experience and track record
- Key accomplishments at company
- Education/credentials]
```

The paragraph therefore covers what the person does now, their earlier career and record, what they have achieved at this company, and their education or credentials.